To switch capabilities on per cloud, the author of an open-source Markdown note-taking plugin stores a true-or-false flag for each Claude feature and provider. Anything that isn't a clear yes gets marked false.

Two values are too few. A Claude feature's status on a provider platform is one of four:

- **GA:** generally available, like citations on Amazon Bedrock.
- **Beta:** like context editing on Microsoft Foundry.
- **Not supported:** like web fetch on Google Cloud Vertex AI.
- **Unconfirmed:** not verified either way, like token counting for Claude Fable 5.2 and Claude Mythos 5.2 on Bedrock.

The last value is the one that a boolean distorts most. Unconfirmed doesn't mean unsupported, so marking it false records a refusal that was never established, while marking it true promises something unchecked. The plugin should store all four states and treat unconfirmed entries as needing a test on that platform.